Find the earliest Claude API call that you want to see in OpenTelemetry, and put your tracing setup above it. That is the ordering rule for the Anthropic Python SDK: provider first, traced call second. If a script's first `client.messages.create(...)` is meant to produce a span, the tracer provider has to be registered by the time that line runs. The registration step is `trace.set_tracer_provider(provider)`, with `trace` imported from the `opentelemetry` package and `provider` an instance of `TracerProvider`.